# Troubleshooting: a Claude Platform on AWS request is missing from CloudTrail

**Symptom.** You searched AWS CloudTrail for activity on Claude Platform on AWS (the Claude API run by Anthropic and accessed through your AWS account) and found no matching event.

**Check 1: which ID did you search for?** Each response has two ID headers. The one indexed in CloudTrail is `x-amzn-requestid`, the primary AWS request ID. The secondary `request-id` header is Anthropic's identifier and belongs in conversations with Anthropic support. Repeat the search with the AWS value.

**Check 2: is the operation a Data event?** CloudTrail records Data events only when data event logging has been explicitly configured. Inference calls are in this group, along with batch, file, skill, model, user profile, and usage and cost report operations. Claude Managed Agents operations are Data events too, with vaults and webhooks as the exceptions. The fix is to configure data event logging, which brings additional CloudTrail charges.

**Check 3: is it a Management event?** These are logged by default, so missing data event configuration doesn't explain the gap. Operations on workspaces, external keys, telemetry destinations, compliance, vaults, webhooks and rate limit increase requests all belong here. Seeing webhook events but no inference events is the expected pattern when Data events haven't been configured.

**Check 4: did the request cross the AWS gateway?** CloudTrail can capture every request routed through the gateway and nothing that bypasses it. Certain Claude Console pages talk to Anthropic directly. When the action came from one of those pages, no CloudTrail setting will make it appear.